An amateur football league has volunteers submit match reports as free text. Claude converts each report into a record that follows the developer's schema, and tools then update the standings. The developer plans to patch up malformed output with regular expressions and push it through anyway.

For one case, the Claude API gives an explicit signal not to do that. If the response's `stop_reason` field is `"schema_enforcement_failed"`, the output never matched the schema. The correct handling has two parts: discard the output, and run no tools. In TypeScript, the guard belongs ahead of any parsing or tool execution in the handler:

```typescript
if (response.stop_reason === "schema_enforcement_failed") {
  // discard response.content and run no tools
  return;
}
```

This value differs from `"tool_use"`, which is the stop reason that tells the application to execute a tool and continue.